A genealogy app lets users question an assistant about hundreds of transcribed family letters, which sit in Claude Opus 5.5's prompt cache. When a request is refused, the app resends the conversation to a different Claude model, and its developer dislikes paying a second time to cache the same letters.

Fallback credit, a beta feature of Claude Platform, exists for this case: retrying a refused request on another model, called the fallback model, without paying to cache the conversation twice. The app sends the beta header `fallback-credit-2026-07-01` on the original request. The refusal then carries a credit token, which the retry redeems within 5 minutes. Tokens that the refused request read from its cache are billed at the fallback model's cache read price rather than its write price. The refusal itself and any server tools that ran before it aren't refunded.